`aud_tenant` is an optional field on a `wag` credential, which configures workload authorization grants in Claude Managed Agents (a by-request beta on the Claude API). Its value is the identifier of your account on the MCP server's authorization server:

```json
"aud_tenant": "acme-prod"
```

Set the field if the server requires it, which is typically the case when you have several accounts on one server. The MCP server's documentation tells you whether it's needed.